A plant with no systems connected and no CAD backend can still get a trade study written, because a completed matrix and some pasted figures are enough. Where more is available it gets used, including Microsoft 365 documents for the matrix and analysis results, cost from Oracle NetSuite or Infor M3 when the ERP is connected, and a design-space-explore variant manifest if one exists. The Claude for Manufacturing skill that works this way is trade-study-report, whose compatibility note opens with "Requires none."